**Two winners are picked, yet nothing is ready to report**

Choosing the fastest Claude API setups on an eval leaves two questions open: how much each change contributed, and which numbers to publish. Switching off each retained change a single time answers the first by giving its share. Running the chosen setups again in a new full pass answers the second, because that pass supplies the reported figures. These are the removal stage and the final re-run, the two stages that follow the choice of results in a measured latency search.